Git entries in `allowedPluginMarketplaces`, the Claude Desktop setting that lists permitted plugin marketplaces, changed for third-party (3P) deployments in v18.19841.1 (2026-12-01). The app began to copy files behind symbolic links, and the update fetched these marketplaces again, even ones pinned to a commit. A plugin is left out when its folder or manifest is a submodule or a link that the app can't copy. The fix is to use real files there and then update the pin.